**URL mode elicitation in MCP: what it does**

URL mode elicitation is one of two elicitation modes in the Model Context Protocol (MCP), specification 2026-07-28; the other is form mode. With it, a server directs the user to an external URL, and the interaction there is out of band: it must not pass through the MCP client. The mode is essential for auth flows, payment processing, and other sensitive or secure operations. Its design may change in future protocol revisions.